**Q: My interest in MCP is less about code and more about how the community runs itself: processes, values, that kind of thing. Is there a place for someone like me to follow that work?**

The Model Context Protocol (MCP) has a Governance working group devoted to that area. Its role is to refine, document, and steward MCP's governance processes and community values. Sarah Novotny leads the group, and its Discord channel is `#governance-wg`. Governance is one of the active MCP working groups alongside technical ones such as Transports and SDK, and like them it runs under a charter that sets its scope, leads, and operations.